Pull requests at a warehouse-robotics firm need a reviewer with a fixed persona, general-purpose tools and access to the firm's test command, all defined in one place.

In Claude Managed Agents that place is the agent object, which holds `model`, `system` and `tools`. With the Python SDK, `client.beta.agents.create` takes the role as the `system` prompt, and a single `tools` list mixes the built-in toolset `agent_toolset_20260401` with developer-defined `"type": "custom"` entries:

```python
agent = client.beta.agents.create(
    name="Code Reviewer",
    model="claude-opus-5-6",
    system="You are a senior code reviewer.",
    tools=[
        {"type": "agent_toolset_20260401",
         "default_config": {"permission_policy": {"type": "auto"}},
         "configs": [{"name": "web_fetch", "enabled": False},
                     {"name": "web_search", "enabled": False}]},
        {"type": "custom", "name": "run_tests",
         "description": "Run the test suite",
         "input_schema": {"type": "object",
                          "properties": {"test_path": {"type": "string", "description": "Path to test file"}},
                          "required": ["test_path"]},
         "permission_policy": {"type": "auto"}},
    ],
)
```

Agents are persistent, so this call belongs in setup. The firm stores `agent.id` and reuses it for every session.